The `managed` role in Claude Enterprise takes two scopes to assign through an Enterprise Admin API key. One is `write:members`, the scope for changing roles and creating invites. The other is `write:rbac_groups`, the scope for managing groups and their members. Both must be selected whether the role is set in a role change or in an invite, and the two together also assign groups on an invite.